**Q: I'm new to the billing side of things. When an invoice in Sequence has been adjusted, can Claude help me look at the adjustment next to the invoice it relates to?**

It can, through the Sequence connector for Claude. Reviewing credit notes is one of the connector's five key features: Claude can check credit notes and adjustments alongside their related invoices. The two credit note tools are `getCreditNote` and `listCreditNotes`. The connector also has invoice tools, including `getInvoice` and `listInvoices`. Because the connector is designed for plain-language questions about Sequence billing data, you can simply ask Claude to show the credit notes along with the invoices they relate to.